Two demand-letter decisions are treated as practice-level for in-house counsel in Anthropic's litigation-legal plugin (claude-for-legal repository), even though the posture of each letter is chosen per matter. One is the dollar line separating demands that are only recorded from those that lead to a new matter, known as the materiality threshold for matter creation. The other is who must be notified, and when, before sending, which is called insurance-tender timing. Both are asked during setup by the in-house path of the `/cold-start-interview` skill.